# Troubleshooting: Deleting a Skill Version on Claude Platform on AWS

**Symptom:** a call to the Delete Skill Version endpoint on Claude Platform on AWS does not return status 200.

**Compare your request with a complete one.** The AWS form is signed with SigV4, the AWS request-signing scheme, and it includes a session token and a workspace ID:

```bash
curl https://aws-external-anthropic.$AWS_REGION.api.aws/v1/skills/$SKILL_ID/versions/$VERSION \
    -X DELETE \
    -H 'anthropic-version: 2026-10-21' \
    --aws-sigv4 "aws:amz:$AWS_REGION:aws-external-anthropic" \
    --user "$AWS_ACCESS_KEY_ID:$AWS_SECRET_ACCESS_KEY" \
    -H "x-amz-security-token: $AWS_SESSION_TOKEN" \
    -H "anthropic-workspace-id: $ANTHROPIC_AWS_WORKSPACE_ID"
```

`$AWS_REGION` appears twice, once in the hostname and once in the `--aws-sigv4` string, so confirm that the variable is set.

**Check the header names.** The endpoint defines two header parameters, `anthropic-version` and `anthropic-workspace-id`. Both are optional strings, and the AWS request above sends both.

**Check what `$VERSION` contains.** The `version` path parameter takes the version ID. A request that carries the `skills-2025-10-02` beta header follows a different rule and addresses the version by its Unix epoch timestamp, such as "1759178010641129". Make sure the kind of value in the path matches the presence or absence of that beta header.

**Read the error code.** For a 400 status, open the response body and find `error.details.error_code`. Two codes belong to Delete Skill Version:

- `claude_code_key_creator_not_member` (HTTP status 400)
- `organization_on_hold` (HTTP status 400)

A failure that shows neither code may be one of the general HTTP errors, which any Claude API method can return.